`anthropic-version` is a request header that the Claude API's beta Get Spend Limit endpoint, `GET /v1/organizations/spend_limits/{spend_limit_id}`, accepts as an optional string. The endpoint retrieves a spend limit, a configured cap on metered spend, by ID. Its example request includes the header with the value `2026-10-21`, passed to curl like this:

```bash
-H 'anthropic-version: 2026-10-21'
```